`budget`, `title` and `metadata` sit outside the rule that governs agent-configuration updates in Claude Managed Agents (beta). That rule says only `tools` and `mcp_servers` can change once a session exists, and it concerns the settings drawn from the agent, such as `model`, `system` and `skills`. These three session fields are handled separately, through session-update paths of their own. A budget's amount is expressed in cents, so "500" means $5.